# Memo to the product team: status text for our two Claude features

You asked whether both the report builder and the background research agent can tell users what Claude is doing while they wait. The answer differs for each.

**Report builder.** It streams from the Messages API, and users currently see nothing while Claude thinks. Thinking titles, which are in beta, address that gap. A title is a short line naming the work in progress, and titles arrive during the reasoning.

We have to choose one display. Titles replace the summary inside each thinking block, so a single request cannot show both. If we want a status line, titles fit. If we want users to read the reasoning, we need the thinking summary. Progress updates are the third choice, for showing only the notes between tool calls.

**Research agent.** It runs on Managed Agents, where titles are unavailable. An agent has no `thinking` field, and without that field there is no display setting. Session events are how we follow an agent's progress, so that screen should be built on them.

**Design implications.** Titles follow no timetable. One block may produce several and another may produce none, and they can end before Claude finishes reasoning. Please design a spinner or similar indicator that shows until a title arrives, and do not present a quiet period as a stall. We can add an estimated token count to the same stream to keep progress visible.

**Budget.** Showing less text does not lower spend, because we pay for the full thinking tokens.